**Nonstandard keywords in structured output and strict tool schemas**

Nonstandard schema keywords are those that fall outside JSON Schema, `nullable` being one of them. Claude Opus 5.6 answers most of them with a 400 error when the schema is used for structured outputs or strict tool use. Acceptance by Claude Opus 5.5 is no evidence that a keyword is safe on the newer model. Each such keyword should be deleted or replaced before the schema is sent to Claude Opus 5.6.